**Q: I submitted a Message Batch through the Claude API. What URL do I call to get the answers back?**

Send a `GET` request to `/v1/messages/batches/{message_batch_id}/results`. This is the Claude API endpoint named Retrieve Message Batch results. It takes one path parameter, `message_batch_id`, a string containing the ID of the Message Batch whose results you want. Put that ID into the URL between `batches/` and `/results`:

```bash
curl https://api.anthropic.com/v1/messages/batches/$MESSAGE_BATCH_ID/results \
    -H 'anthropic-version: 2026-10-21' \
    -H "Authorization: Bearer $ANTHROPIC_API_KEY"
```

Here `$MESSAGE_BATCH_ID` is a shell variable holding your batch's ID, and `$ANTHROPIC_API_KEY` holds your key. The response streams back as a `.jsonl` file with one result per line.